**`read:compliance_org_data` and `read:compliance_user_data`: the pair needed for a group walk**

`read:compliance_org_data` and `read:compliance_user_data` are scopes granted on a Compliance Access Key (`sk-ant-api01-...`), the only key type that the Claude Compliance API's directory endpoints accept. The group endpoints divide between the two. List Compliance Groups and Get Compliance Group fall under `read:compliance_org_data`, while List Compliance Group Members falls under `read:compliance_user_data`. An end-to-end walk reads the groups first and then each group's members, so it touches both scopes. Create the key with both of them selected.